**Q: Is it true I can answer "I decide myself" when the corporate-legal setup asks who signs off above me?**

Yes. The escalation question in Part 1 of the corporate-legal plugin's cold-start interview (anthropics/claude-for-legal) accepts a name, a role or "I decide myself." It asks who a matter goes to when a review finds something needing a more senior sign-off, for example a novel issue in diligence, a materiality threshold decision or a consent matter with director conflicts. Your answer feeds the escalation routing of /diligence-issue-extraction, /material-contract-schedule, /written-consent and every other skill in the plugin. It is how the plugin knows when to say "you can handle this" versus "loop in [X]."